Ten million tokens read from the prompt cache cost $10 on Claude Fable 5 and $2.50 on Claude Fable 5.1, because the rate for cache hits and refreshes is $1 versus $0.25 per million tokens. The same gap separates Claude Mythos 5 from Claude Mythos 5.1, both of which have limited availability. Nothing else in the price differs across these four models: per million tokens, input is $10, output is $50, a 5-minute cache write is $12.50 and a 1-hour cache write is $20, all in USD.